`usage`, the object in a Claude Messages API response that carries token counts, also includes an `inference_geo` field indicating where inference ran for that request. A response served in the US looks like this:

```json
{
  "usage": {
    "input_tokens": 25,
    "output_tokens": 150,
    "inference_geo": "us"
  }
}
```

With the Anthropic Python SDK, the same value is read as `response.usage.inference_geo`.